An insurance broker places property coverage for mid-sized companies. He has heard that one AIG unit is looking at more requests and answering them sooner, and he would like to know what changed there and by how much.

The unit is AIG's Lexington Middle Market Property business, one of the company's largest businesses in North America. According to Anthropic's AIG case study, the change came from Underwriting by AIG Assist, a tool that AIG created in collaboration with Anthropic to process and analyze submission data. As of March 31, 2026, it enabled underwriters in that business to review over 30% more submissions and to quote them 55% faster. For the broker, the first figure concerns how many requests get looked at, and the second concerns how quickly a quote is produced. Both are the case study's figures for that business at that date.